Effort comes before prompt steering in the order of fixes for shallow Claude answers when thinking is in use on the Claude API. Effort sets how many tokens Claude spends on the whole response, so raising it is step one. Steering thinking from the prompt is step two. The starting prompt should leave out any "think step by step" instruction, since thinking, the work Claude does before it answers, already does that job.